**I sent an interim message for a slow tool and the call ended. Why?**

*I returned "tests started, please wait" as a plain `tool_result`, planning to send the real output afterward.*

The wording of the text doesn't keep a call open on the Claude Messages API. The block's `status` field does. Async tools distinguish two kinds of `tool_result` block. A running result carries this field and leaves the call open:

```json
"status": "running"
```

Every other `tool_result` block is a final result, and a final result ends the call. Your "please wait" block lacked `status: "running"`, so it counted as the call's final result. Put that status on the interim block, then send a block without it when the tests finish.